Hiro's team runs combined embedding and keyword search over chemistry lab notes. A colleague has built a specialized lookup for compound names, and Hiro worries that adding it means rewriting the merging logic.

The `Retriever` design for hybrid RAG search in Claude Academy's "Claude with Amazon Bedrock" course is modular, so the addition is easy. The `Retriever` is a Python class that forwards a question to its indexes and merges their results with Reciprocal Rank Fusion. Any new search method can join the pipeline, whether it's a different embedding model, a specialized domain search or another retrieval technique. The condition is that it implements the same interface as `VectorIndex` and `BM25Index`: `add_document()` and `search()`. The constructor already accepts any number of indexes:

```python
def __init__(self, *indexes):
    self._indexes = list(indexes)
```

Hiro gives the compound lookup those two methods and passes it in as a third index.